**Q: A coworker told me Claude's thinking feature only works on Anthropic's own API. We call Claude through Amazon Bedrock and might add Microsoft Foundry. Are we out of luck?**

Your coworker is mistaken. Thinking, which lets Claude reason through a problem before answering, works for all models through the Messages API on these four platforms:

- Amazon Bedrock
- Amazon Bedrock (bedrock-runtime)
- Claude Models on Google Cloud (Google managed)
- Microsoft Foundry

The feature's status is stable on each. For these four, the Messages API is the listed route to thinking. The platforms that offer it through Managed Agents as well are the Claude API, Claude Platform on AWS, and Claude Models on Google Cloud (Anthropic managed).